The `deadlines` skill of Anthropic's legal-clinic plugin, published in the claude-for-legal repository, states that "A clinic's biggest operational risk is a missed deadline." It explains that law school clinic students carry multiple cases, work part-time and turn over every semester. Deadlines that live only in individual students' heads, it says, get dropped at handoff, forgotten during finals week, or missed when a student unexpectedly withdraws from the clinic.